# Decision guide: returning to a conversation with the TypeScript Claude Agent SDK

A session is the stored history of an agent's conversation. Which mechanism brings it back depends on which session you need and where your code runs.

**You want the latest conversation in this directory.** Set `continue: true` in the options of each follow-up `query()` call. The SDK finds the most recent session in the current directory by itself, and you track no ID. This is the TypeScript route for multi-turn chat, because the TypeScript SDK offers no session-holding object comparable to Python's `ClaudeSDKClient`.

**You want one particular conversation.** Capture `session_id` from the result message and pass it as `resume`. Typical cases include:

- Acting on a finished task, so the agent uses its earlier analysis and does not re-read files.
- Carrying on after a run ended at a limit.
- Restoring a conversation after your process restarts, with an ID you saved before shutdown.

**The next call may run on a different machine.** An ID alone is not enough, since the session file has to be present on the machine that resumes it. For multiple hosts or serverless environments, use a `SessionStore` adapter to mirror transcripts to shared storage.

**You are considering `createSession()`.** Rule it out. It belonged to the experimental V2 session API, built around a `send` / `stream` pattern, which was removed in TypeScript Agent SDK 0.3.142. The replacement is `query()` with the continue, resume and fork options.

| Need | Use |
| :- | :- |
| Most recent session, current directory | `continue: true` |
| A specific session on this machine | `resume: sessionId` |
| A session across machines or serverless | `resume` plus a `SessionStore` adapter |